**Decision guide: a crowded list of latency ideas for a Claude API agent**

Suppose the backlog holds many proposals for making an agent on the Claude API finish sooner. Three decisions sort them.

**First, what does each idea touch?** The answer determines the cheapest measurement that can see it.

| The idea | Measure it with |
|---|---|
| Alters what Claude sees or writes across a task, such as a new output shape | The whole eval, the project's task set that scores quality |
| Acts on the shape of traffic | The logs |
| Sets a limit | A count on recorded runs |

**Second, how many levers compete?** If there are a lot of them, or if the choice of model and the effort setting are among them, consider a search over configurations. A search changes how credit is reported: for each change that survives, state how the result shifts when only that change is removed.

**Third, was a lever that costs money measured?** Fast mode, which buys faster output at higher cost, is one example. If any such lever was timed, put two results at the top of the findings, next to each other. One is the best configuration costing no more than today. The other is the best configuration inside the cost limit. The first tells the reader what the changes deliver with no added spending, and the gap between the pair is what the additional dollars purchase. Recommend one of the two and say what would change that choice; the person who asked for the work makes the decision.